**Brian Impact Foundation: origins, constraints and a software response**

Brian Impact Foundation is a nonprofit whose focus is using technology to solve social problems. It works through two channels. Nonprofit organizations receive grants from it, and individual innovators receive support through fellowships. Anthropic's customer case study lists the foundation as a small organization in the Asia Pacific region that uses the Claude Platform.

The foundation traces back to Brian Beom-su Kim, the founder of Kakao. In 2021 he pledged to give more than half of his $8.9 billion net worth to social causes. He launched Brian Impact Foundation to back individuals and organizations that apply technology, especially AI, to social problems.

A large pledge did not come with a large staff. Like most nonprofits, the foundation runs lean: at the time of Anthropic's case study, just 13 people managed millions of dollars in grants. Project director Soomin Syd Kim described what that meant for choosing fellows: "Even though you try your best to go through every candidate in a very equitable way, you run out of time and resources."

Her team turned to generative AI with two aims, which were to expand the fellowship applicant pool and to assess each candidate more thoroughly. The platform they built is called the Benevolence Enhancing Expert System, shortened to BEES. It uses Claude, Anthropic's large language model, to turn massive amounts of data into an easy-to-read summary about potential fellows.